**Q: `modelsUsed` is missing on most of my subagent results, and on one of them the same model is listed twice. Bug in the TypeScript Agent SDK?**

Both observations are expected. On `AgentOutput`, the result of the `Agent` tool, `modelsUsed` lists the models the subagent used, in order, and it is present only when a model swap happened mid-run. A run that stayed on one model has no such field. A repeated entry means the run swapped away from a model and later swapped back to it.

On a result with `status: "async_launched"`, which marks a background task, the list covers the models used before backgrounding. The field requires Claude Code v2.1.212 or later, so the SDK release needs the same patch number or later.